The on-call channel for a veterinary clinic's appointment-notes assistant fills up with alerts that show a bare number, such as 402 or 529. The developer wants each alert to carry a readable label so the night staff know what broke.

No invented labels are needed, because the Claude API pairs every HTTP error status with a named error type. A lookup table in the alerting code covers the set:

```python
CLAUDE_API_ERROR_TYPES = {
    400: "invalid_request_error",
    401: "authentication_error",
    402: "billing_error",
    403: "permission_error",
    404: "not_found_error",
    413: "request_too_large",
    429: "rate_limit_error",
    500: "api_error",
    529: "overloaded_error",
}
```

The same string arrives in the response body as the `type` field of the `error` object. With these names, an alert reading `billing_error` points to a payment problem, and one reading `overloaded_error` says that the API is temporarily overloaded.